**thinking text is empty on claude 4.7+. why**

That's the default. Claude 4.7 and later models, Claude Opus 5.6 among them, return empty thinking text from the Claude API until you set `display` to `"summarized"`. With that value set, the thinking text appears.

This matters mostly when you change models during a move from extended thinking (the fixed `budget_tokens` mode) to adaptive thinking. An application that shows thinking to its users needs `display` set as part of migrating to a Claude 4.7 or later model, or it will have nothing to render. Keep a separate case in mind too: adaptive thinking happens only when the request calls for it, so a response can have no thinking block at all, and your code should read blocks by type.